**How do we get everyone's intent.md into a consistent format after they brainstorm with Claude?**

Use an organization template. In Anthropic's AI-native SDLC playbook, once the idea is concrete, the originator asks Claude to write the outcome as intent.md, the Markdown proto-spec for the change, following that template. The template can be encoded as a skill, which is how the playbook captures repeat processes. A technical team member sets the skill up and a lead signs off on it. The template can cover the problem, the proposed outcome, affected users and systems, constraints, and open questions.